Having Claude relearn a project's conventions in each new Claude Code session is avoidable. Write down what Claude learned, for example that the project uses named exports rather than default exports, and every session begins with that context already in place. The file to record these conventions in is CLAUDE.md, and filling it in is one of the steps for making a working prompt repeatable.